**Warm vs. cold cache in Claude Code `/usage`: meaning?**

The `Prompt cache (main)` line, shown by `/usage` in Claude Code v2.1.251 or later, ends with the cache's current state. Warm means the cached prefix is still inside its cache lifetime, and cold means it no longer is. The TTL in effect, which is that cache lifetime, is displayed too, as in `warm (1h TTL, last activity 40s ago)`. With a cold cache, the line tells you how long the session has sat idle.

You may see neither word. If no response has reported cache tokens, the line finishes with `no prompt caching reported by the API` in place of the warm or cold status.